A freelance web developer keeps several Claude Code sessions open for different client sites. He has been closing the other sessions whenever he starts delicate work in one, because he doesn't want their messages reaching Claude halfway through a task. He would still like to know when something was sent.

Closing sessions isn't needed. Claude Code's `crossSessionInbound` setting governs incoming messages, for example a `SendMessage` message from another session, and its `"hold"` value matches what he wants: Claude Code displays a notice for the message but does not hand it to Claude. He puts this in `settings.json`:

```json
{
  "crossSessionInbound": "hold"
}
```

The other two values wouldn't suit him. `"accept"` passes the message to Claude, and `"refuse"` throws it away.